Preparing a SaaS cost report before stand-up involves different kinds of work: finding current pricing pages online, analyzing costs with code, working in a spreadsheet and summarizing for executives. A single agent run can cover all four, using web search, Python in its sandbox, an Excel spreadsheet skill and a written executive summary. Claude Managed Agents is the suite of APIs that hosts such a run.